Claude's memory import, the feature that brings memories from another AI provider into Claude, is offered on six plans: Free, Pro, Max, Ultra, Team, and Enterprise. It works in two places, Claude on the web and Claude Desktop. The feature is experimental and still in active development, which means Claude may not always successfully incorporate what you import.